`build-agent`, a skill in Anthropic's Small Business plugin that converts a manual task into a reusable skill, sorts each part of the task into one of three categories. Fixed covers the sequence, the sources, the output format and the rules. Varies covers dates, names, amounts, which file and which customer. Judgment covers the parts where the owner decides, and these become approval gates, points where the new skill waits for the owner's say-so. The sorting matters, the skill says, because hardcoding one occasion's specifics yields a skill that works only for that occasion.